**Choosing identifiers for tool search**

Tool search in the Claude beta Messages API comes in a regex form and a BM25 form. For both, the `type` may be written with the `_20251119` date suffix or without it, while the `name` never carries the suffix. The regex form therefore uses `"tool_search_tool_regex_20251119"` or `"tool_search_tool_regex"` as its type and `"tool_search_tool_regex"` as its name. The BM25 form pairs `"tool_search_tool_bm25_20251119"` or `"tool_search_tool_bm25"` with the name `"tool_search_tool_bm25"`.

```json
{"type": "tool_search_tool_regex", "name": "tool_search_tool_regex"}
```